**Q: We have several linked Claude orgs. Do I configure SSO and the Compliance API in each?**

No, both are handled at the parent organization. That is the organization a company with Claude Enterprise normally has above its linked Claude Console and Claude Enterprise organizations.

Single sign-on is configured on the parent and covers all of the organizations linked to it. Certain features follow the same pattern, and the Compliance API, which reads records for audits, is one of them: you turn it on one time for the parent, and it then applies to every linked organization. If your parent holds one Enterprise organization and two Console organizations, a single SSO setup and a single Compliance API activation serve all three.